Rosa tunes pianos for a living and has run her bookings through the same Hotmail address for years. She uses Claude on her own and wonders whether it can reach that old mailbox, since she has no company account behind it.

Anthropic's changelog entry "Connect a personal Microsoft account to Claude" answers her question. It announced that individual users can connect their own Outlook.com, Hotmail, Live, or MSN account to Claude, and Rosa's address is one of those four kinds. The connection links two Microsoft services, Outlook and OneDrive, so it covers her mail and calendar as well as her stored files.

The link is made through the Microsoft 365 connector. Rosa adds it in Connectors on the web and chooses Personal account. The changelog files the feature under Plugins, for the Individual account type.